`law-student` is the Claude for Legal plugin for people studying law, published in Anthropic's anthropics/claude-for-legal repository. Its features are Socratic drilling, case briefing, outline building, IRAC grading, cold-call prep, flashcards, bar prep, exam forecasting and study planning. The repository's README characterizes it as "Learning mode, not answer mode" and states that the plugin never writes the answer for the student.